**Scenario: three paused jobs resume on Monday**

Three jobs were paging through Anthropic's Compliance API on Friday when their host was shut down. Each saved its position. More than 24 hours have passed, and the right way to resume differs for each one.

*Job A was reading the Activity Feed.* It saved a `last_id` cursor from a page that came back successfully, and that cursor is still valid, so the job continues with it as `after_id`. If its final Friday request ended in a 5xx, a timeout, or a network error, the position did not advance, and the job repeats the same request with the same cursor. It adopts the next cursor only once the page that the cursor points past has been stored.

*Job B was reading local session messages.* One pass through the pages is called a walk, and on this endpoint a walk's `page` tokens expire 24 hours after its first page. That window has closed, so the job restarts with no `page` parameter.

*Job C was reading the local session list.* The endpoint will accept its old `page` token. However, the token is re-evaluated against the current retention boundary, and sessions can be skipped as a result. List walks on this endpoint should finish within 24 hours, and this one did not.

The jobs also detect the end differently. Job A stops when `has_more` is `false`. Local and remote session endpoints do not return `has_more` at all, so jobs B and C stop when `next_page` is `null`.